**Our backend is written in Go. With no Python or TypeScript in the stack, where do we send text to get Voyage AI vectors?**

Call the Atlas Embedding and Reranking API directly over HTTP. No SDK is involved, and the embeddings endpoint is:

```text
https://ai.mongodb.com/v1/embeddings
```

Any code that can send an HTTP request with a JSON body can use it with a model such as `voyage-4`. Check one thing about your credential first. Model API keys created in MongoDB Atlas work with `ai.mongodb.com`, with a single exception: a key that is scoped to a geography uses that geography's endpoint instead of this host. The complete request and response reference is "Create text embeddings" in the Atlas Embedding and Reranking API documentation.